`str_replace_based_edit_tool` is the name under which the text editor tool is given to Claude. It goes in the `tools` array of a Messages API request, together with a versioned type such as `text_editor_20250728`. In Python the argument looks like this:

```python
tools=[
    {
        "type": "text_editor_20250728",
        "name": "str_replace_based_edit_tool",
    }
]
```

This entry offers Claude the Anthropic-defined tool for viewing and editing text files.